**Session ended. How does my hook know why? (TypeScript Agent SDK)**

Handle the `SessionEnd` event and look at `reason`. The callback's input is a `SessionEndHookInput`, and `reason` is the one data field it adds besides `hook_event_name: "SessionEnd"`. Its type is `ExitReason`, which is a string drawn from the `EXIT_REASONS` array, so it is one of a defined set of values and not free-form text. The field is required on this type. To tie the reason to a particular session, use the fields inherited from `BaseHookInput`, such as `session_id` and `transcript_path`.

```typescript
function onEnd(input: SessionEndHookInput) {
  console.log(input.session_id, input.reason);
}
```